How a provider exposes its signing keys decides the setting to use when registering it as a federation issuer for Claude Platform's Workload Identity Federation. If it is unreachable from the public internet, upload its keys with `{"type": "inline", "keys": [...]}`. To have Anthropic fetch from a specific JWKS endpoint, give the address in `{"type": "explicit_url", "url": "..."}`. When `/.well-known/openid-configuration` is served at the issuer URL, `{"type": "discovery"}` applies. Whichever form fits is sent as the issuer's `jwks` field.